DocSend, Gamma, Lovable and v0 are named together in one Claude marketplace listing as the products that a plugin positions itself against. That listing says the plugin is an alternative to all four and that it was built for remote and distributed global workflows. The plugin is Docfarm, whose slogan is "Create with Claude, share with Docfarm."